**The Claude Tag GitLab connector is API-only**

The GitLab connector for Claude Tag covers the GitLab API and nothing else. Its token authenticates API requests and does not authenticate git. As a result, two git operations over HTTPS fail even when the connector is in place: cloning a private project, and pushing to any project. When Claude needs a repository cloned into its session workspace, that repository has to be connected through GitHub instead.